After a rebrand, Aisha's bike rental business has a new web address, and the overlays and embedded forms she built in Poptin need tidying. One should move to the new domain, a summer offer should stop for now, and two have confusing names. She also wonders whether Claude could design a fresh one.

The `manage-poptin-popups` skill in the Pop Ups & Forms - Poptin plugin, listed in the Claude marketplace, handles the tidying. It inspects and manages existing Poptin popups and embedded forms, including rename, pause, resume, domain changes and deletion. Aisha can have the domain changed, pause the summer offer and resume it later, and rename the two unclear ones. Her last question goes to the same skill, which is also used to explain current limits on popup creation and design.